"Working with the API" is a 9-lesson module in the Claude Academy course "Claude with Amazon Bedrock", which teaches the use of Claude models through the AWS Bedrock API. The module covers five topics: API authentication, basic requests, conversation management, system prompts, and structured output generation. It is listed right after the course introduction.